**An automated bug hunt refused in an isolated checkout**

Chasing a regression in a game engine, Aiko asked Claude Code to find the bad commit by having git test revisions automatically. The work was running in an isolated worktree, a separate git working copy of her repository, and `git bisect run` was refused.

Worktree isolation causes this. Claude Code 2.1.325 (November 13, 2026) changed it so that an isolated worktree session or agent is refused these commands:

- `git bisect run`
- `git maintenance register` and `git maintenance start`
- `scalar`'s set-up commands

The release also made the refusal informative: the session or agent is told what still works. Aiko can read that message to see which options remain inside the isolated worktree, and plan the bisect around them instead of retrying the refused command.